**Supplying missing XCB libraries to the Zoom Meeting SDK**

Package names for the XCB fix differ by distribution in the Zoom plugin's Meeting SDK Linux reference. An Ubuntu machine runs `apt-get install libxcb-image0 libxcb-keysyms1`, and a CentOS machine runs `yum install xcb-util-image xcb-util-keysyms`. These installs are the remedy when an app using the Zoom Meeting SDK on Linux prints either of the following lines:

```
libxcb-image.so.0 not found
libxcb-keysyms.so.1 not found
```